An operations manager is planning a rollout of Claude Cowork and wants the full menu of Anthropic's learning material for it. Searching keyword after keyword leaves her unsure whether she has seen everything.

For a complete inventory, the Claude Academy connector offers `list_content`. This tool lists everything published on Claude Academy, Anthropic's free learning site, with optional filters for kind of content or for product. A prompt like "List every Academy tutorial for Claude Cowork" uses both. Courses in the list show how many lessons they hold, and items with video say how many videos they have, which helps her estimate the effort.

Individual lessons will be missing from an ordinary listing. They appear only when the request asks for `kind=lesson`, or by way of their course. If she wants lesson titles, she has to ask Claude for lessons explicitly.